**Finding MCP tools with a plain-language query**

To find a tool without seeing every definition, a model connected to a Model Context Protocol (MCP) host can describe what it wants in natural language:

```typescript
search_tools({ query: "update salesforce record" })
```

The reply is concise, holding just names and one-line descriptions, with entries such as:

```typescript
{ name: "salesforce_updateRecord", description: "Update fields on a Salesforce object" }
```

`search_tools` is one of a few meta-tools that the host itself exposes for searching. This step is the catalog layer of progressive discovery, the pattern that loads full tool definitions only as needed.